Three chores come with building Claude API message thread (beta) requests yourself. You remove `system` and `tools` from each continue request. You resend fixed fields like `model` and `thinking` unchanged on each turn. After a `pause_turn` stop you send an empty continue request and replay the conversation on a 404 error. The SDK thread helper handles the first two on every turn, and it handles the third when you call `send()` without messages (`Send()` in Go and C#, `send_message()` in Ruby).